# Checking that generated code is valid as well as sensible

When a prompt sent through the Claude API asks for code, confirming that the reply makes sense is not enough to evaluate it. An evaluation also has to verify that what came back is syntactically valid and is in the format the prompt requested. A developer testing a prompt that should return JSON, for example, needs to know whether the text really parses as JSON. The technique that adds these syntax and format checks to an evaluation is called code-based grading.